The Activity page for Claude Tag, the version of Claude that works in a team's Slack channels, sits under Claude Tag in Organization settings. It gives an organization-wide view of three things: scheduled work, memory files, and an hourly export of the network calls Claude Tag made through Agent Proxy. Access is limited to Owners of the Claude organization. A member who holds the built-in Admin role cannot open it.